Someone at a plant might open a sourcing job with "who else can make this?", "get quotes on this," "source this part," "we need an alternate supplier" or "send an RFQ to suppliers" (an RFQ being a request for quote). Later they might say "chase the suppliers," "compare these bids" or "we're going with this supplier." All eight phrases are listed as cues for one skill in the Claude for Manufacturing plugin, `supplier-quote-request`.